SEP-2567 (created 2026-03-11) offers its handle security recommendations as guidance, not as a Model Context Protocol (MCP) requirement. The recommendations include validating `(handle, auth_context)` on every call for authenticated servers and using at least 128 bits of secure entropy with a bounded lifetime for unauthenticated ones. The protocol has no handle concept, so it has nothing to enforce them against.